**Comparison note: three nonprofit projects carried out with Claude**

Claude Academy's "Claude for nonprofits" collection presents several real-world style projects. Three of them, covering grants, a campaign and a hire, differ in where they start and what constrains them.

**Grants.** "Find funders and report on grants with Claude for Nonprofits" starts with preparation. The user makes a map showing where the organization keeps its records, plus a voice guide. The workflow then tracks a nonprofit through finding funders and drafting a grant report. The division of labor stays the same at every step: Claude supplies research or a first draft grounded in the organization's documents, and the person reviews that output before putting it to use.

**A campaign.** "Plan a year-end campaign with Claude" is defined by limited capacity. The organization has no marketing staff, so the planning falls to an operations lead, and the time available is five hours a week.

**A hire.** "Hire and onboard a new team member with Claude" is defined by its span. An operations manager needs to fill a development associate seat, and the example reaches from the open role to the first 90 days.

Someone facing a funder search or a grant report would open the first. The second suits a person handed a campaign without a marketing team, and the third suits a manager with a vacancy to fill and a new colleague to onboard.